# Design note: a change log for agents and environments from Claude API webhooks

**Goal.** Record one row each time a Claude API beta webhook reports a change to an agent or an environment.

**Events in scope.** For agents, these are `agent.created`, `agent.updated`, `agent.archived` and `agent.deleted`. For environments, they are `environment.created`, `environment.updated`, `environment.archived` and `environment.deleted`.

**Resource column.** Agent events supply `agent_id` and environment events supply `environment_id`, each being the ID of the resource that triggered the event. A generic `id` inside the event data holds the ID of whatever resource the prefix of `type` names, which looks convenient for a shared column. That field is deprecated, however, and the replacement is the field named for the resource (as `session_id` is on a session event), so this design reads the named fields.

**Time column.** The payload's top-level `created_at` states when the event occurred. It is a string containing an RFC 3339 timestamp (format `date-time`), and the log stores it as the event time.

**Scope columns.** Both `organization_id` and `workspace_id` are present as strings in the data of these events.

**What the log cannot hold.** The data objects for agent and environment events, like those for deployment, deployment run and session events, contain `type` and identifiers only. There are no before-and-after values to record.

The Python mapping below works on the parsed JSON payload:

```python
ID_FIELD = {"agent": "agent_id", "environment": "environment_id"}

def to_row(event):
    data = event["data"]
    resource = data["type"].split(".")[0]
    if resource not in ID_FIELD:
        return None
    return {
        "occurred_at": event["created_at"],
        "event_name": data["type"],
        "resource_id": data[ID_FIELD[resource]],
        "organization_id": data["organization_id"],
        "workspace_id": data["workspace_id"],
    }
```